**Q: A teammate told me that Claude Code has let you check MCP servers into a repo since well before version 1.0. Is she right, and which release was it?**

She is right. Claude Code 0.2.50 introduced a new MCP scope named "project". It allowed users to add MCP servers to .mcp.json files and commit those files to their repository.

The name can cause confusion, because an earlier scope had also been called "project". Version 0.2.49 renamed that previous "project" scope to "local", and renamed "global" to "user". The "project" scope that arrived in 0.2.50, tied to .mcp.json files, was a new one.